**Poll retries on a Claude Code self-hosted runner**

Poll requests are how a runner in a Claude Code self-hosted environment (public beta, Team and Enterprise plans) keeps its session leases refreshed, and each gets 10 seconds. If one times out, is lost, or returns a response the runner can't parse, the runner keeps serving its live sessions and retries after a second or two without waiting for the next scheduled poll. Every additional failure of those kinds doubles the gap, up to 20 seconds. The runner shortens the gap whenever the lease is close to expiring.